Citations from Anthropic's commercial-legal plugin are all flagged as unverified unless a research tool is connected; with one in place, the plugin says it verifies them against a current database. For that reason users are prompted to connect one ahead of their first contract review, either through Settings → Connectors in Cowork or, in Claude Code, by authorizing when a skill asks. The prompt is a step in the closing sequence of the `cold-start-interview` skill in the claude-for-legal repository.